**How to set up Anthropic's Customer Support plugin with more data**

The Customer Support plugin from the anthropics/knowledge-work-plugins GitHub repository is built mainly for Cowork, Anthropic's agentic desktop application, and also runs in Claude Code.

**Step 1: Install the plugin.** Add the marketplace and then install the plugin from it:

```
claude plugin marketplace add anthropics/knowledge-work-plugins
claude plugin install customer-support@knowledge-work-plugins
```

**Step 2: Start using it.** The plugin works out of the box with the MCP connections that come included with it, so commands such as `/triage` and `/kb-article` are available without further setup.

**Step 3: Connect additional data sources.** The richest experience comes from adding more sources in your Claude settings. Four categories are recommended: support platform, knowledge base, project tracker and CRM. Two of them bring in internal material:

- For the knowledge base, add your team's wiki. This gives the plugin internal documentation and your existing KB (knowledge base) articles.
- For the project tracker, add your team's issue tracker. This gives the plugin bug reports and feature requests.

The other two, the support platform and the CRM, are added the same way.

**Step 4: Fill gaps by hand where needed.** If the support platform, knowledge base, project tracker and CRM are not connected, the plugin will ask you to provide context manually. It will also offer frameworks and templates, which you complete with your own data.